# Questions about the models named in a Managed Agents agent

A Claude Managed Agents agent can mention a model in more than one place. These answers concern the object returned by `POST /v1/agents`, a beta endpoint that requires `managed-agents-2026-04-01` in the `anthropic-beta` header.

**Which field names the model that powers the agent?**
That is `model.id`. The top-level `model` field is a `BetaManagedAgentsModelConfig` object, which groups the identifier with three settings: `effort`, `inference_geo` and `speed`.

**Why does a second model appear under `multiagent`?**
It is an advisor, a model that the session's primary thread can consult partway through a turn. In a configuration of `type: "multiagent_20261001"`, the `advisor` member looks like this when switched on:

```json
{"type": "enabled", "model": "<advisor model id>"}
```

The alternative, `{"type": "disabled"}`, means that the agent has no advisor.

**Does an enabled advisor imply subagents or workflows?**
No. `advisor`, `subagents` and `workflows` are the three members of that configuration, and each one is enabled or disabled independently of the others.

**How can the agent produce output more quickly?**
The `model.speed` setting takes `"standard"` or `"fast"`, and `standard` applies by default. Choosing `fast` speeds up output token generation significantly, in exchange for premium pricing.

**Can any model run in fast mode?**
Support for `fast` is limited to some models. An unsupported combination is caught when the agent is created, and the request is rejected.